Claude for Outlook is an add-in that brings Claude into the Microsoft Outlook inbox and calendar. Its intended users are professionals whose work runs through email. Examples include private equity and investment banking associates who manage deal flow, in-house legal teams who run counterparty negotiations, and consultants who track multiple client threads. It is generally available on the Pro, Max, Team, and Enterprise plans.